**Setting the model once for a whole batch**

*All 300 requests in my Claude Message Batch use `claude-opus-5-6`. I figured I'd hand `model` and `maxTokens` to `create()` a single time and list only the messages per item. Is that how the PHP SDK wants it?*

The shape is different: `model`, `maxTokens` and `messages` go inside each request's own `params` array, and `params` sits next to the request's ID key. When the values repeat, generate the requests in a loop.

```php
$requests = [];
foreach ($conversations as $id => $messages) {
    $requests[] = [
        'customID' => "req-$id",
        'params' => ['model' => 'claude-opus-5-6', 'maxTokens' => 1024, 'messages' => $messages],
    ];
}
$batch = $client->messages->batches->create(requests: $requests);
```

The ID key may be `customID` or `custom_id`. Don't write `customId`, which leaves the request without a `custom_id`.